**Onboarding memo: three things to learn after permission policies**

To: engineers joining the Claude Managed Agents (beta) project

You have seen how permission policies decide which agent toolset, MCP and custom tool calls can run. Three neighbouring topics come up in the same week.

**Skills.** A skill gives an agent reusable expertise stored in the filesystem, aimed at domain-specific workflows. If several agents need the same know-how for a particular kind of job, attach it as a skill. Control over when a tool runs stays with permission policies.

**The session event stream.** This is how our code talks to a live session. We send events through it, stream the responses, and interrupt or redirect the session mid-run. Approvals travel this way: a call whose `evaluated_permission` is `ask` appears as an `agent.tool_use`, `agent.mcp_tool_use` or `agent.custom_tool_use` event, and we answer with `user.tool_confirmation`.

**Data handling.** Sessions are stateful resources, and a transcript stays stored until someone deletes it. Two eligibility statements cover the `/v1/agents`, `/v1/sessions` and `/v1/environments` endpoints:

- *Zero data retention (ZDR):* Managed Agents is not eligible. The single exception is self-hosted Managed Agents under Legacy ZDR.
- *HIPAA:* Managed Agents is not eligible, and that status extends to all of its sub-features, permission policies among them.

The exception for self-hosted agents belongs to the ZDR statement. The HIPAA statement covers every sub-feature and names no exception.